**Before I write file-management code for Claude in TypeScript, what are the prerequisites? Part of our traffic runs through Amazon Bedrock, if that matters.**

It matters: the Files API is not available on Amazon Bedrock, nor on Google Vertex AI, so it can't serve that part of your traffic.

On the Claude API, install `@anthropic-ai/sdk` 0.119.0 or later. The Files API is out of beta, so you call `client.files` and send no beta header. Four methods cover management: `list` enumerates files, `retrieveMetadata` inspects one, `delete` removes one, and `download` fetches its content.

```typescript
import Anthropic from "@anthropic-ai/sdk";

const client = new Anthropic();

for await (const f of client.files.list()) {
  console.log(f.id);
}
```

Older code that sends `files-api-2025-04-14` can be moved off that header.